Claude Motion to Mirage is a plugin listed in the Claude marketplace on claude.com. It imports a video made with Claude Motion into Mirage, where the video can then be edited further. The name of the plugin gives the direction of the transfer: Claude Motion is where the video comes from, and Mirage is where it ends up. Its marketplace listing sums up the function in one line: "Import a Claude Motion video into Mirage".